Claude Code v2.1.236 is the dividing line for how the CLI reacts to a failed start of fullscreen rendering, its research preview display mode. A failed start is a fullscreen session crashing before it has started successfully. Versions before v2.1.236 kept starting sessions in fullscreen rendering after such a crash. From v2.1.236 on, Claude Code starts the following session in the classic renderer instead.